**The second call after a failed transcript download**

An insurance broker's training team builds a library of past coding sessions for new hires. Whenever a transcript request to the Compliance API returns 404, a developer messages the session's author to ask what happened.

A list call settles whether the transcript is still obtainable. For a local session, run on a user's machine, confirm the ID against `GET /v1/compliance/apps/sessions/local`. For a remote session, run in the cloud, confirm the ID and its `status` against `GET /v1/compliance/apps/sessions/remote`.

If the session is missing from its list, the transcript is not retrievable. A remote session that is no longer listed has been deleted. A local one has aged past retention or is no longer in an organization the key can read, so its ID should be removed from the queue. A remote session listed as `pending` needs a retry after it leaves that status.